The client path that produced a stream determines which class gathers its events in the Claude API C# SDK. Gathering events while reading lets code react to them and still receive the final message built by the SDK. A stream from `client.Messages.CreateStreaming(parameters)` is non-beta and is collected like this:

```csharp
client.Messages.CreateStreaming(parameters).CollectAsync(aggregator)
```

There, `aggregator` is a `MessageContentAggregator`. When the request goes through `client.Beta.Messages` instead, the class to use is `BetaMessageContentAggregator`.